An engineer has inherited a Flutter app for online yoga classes. The previous owner left a note saying only that it "uses Zoom," and parts of the interface code seem to assume an ordinary meeting. He does not know where to begin checking.

The first check in the Zoom plugin's Video SDK Flutter preflight runbook (in the GitHub repository anthropics/knowledge-work-plugins) is the integration surface, meaning which Zoom product the app is built on. It has him confirm that the app is a Video SDK custom session flow for Flutter and not Meeting SDK. It then has him verify that the UI and state are driven by session events rather than meeting semantics.

The later checks in the runbook cover session tokens, session fields and session events, so they assume the Video SDK. Interface code that follows meeting semantics fails this first check.